**Review comments on an Admin API inventory script**

The Python functions below flatten Claude Admin API objects into rows for an inventory of groups, roles, limits and keys. The author wants to run them with `anthropic-version: 2026-10-21`. RBAC stands for role-based access control.

```python
def group_row(group):   return group["roles"]
def member_row(member): return member["group_id"]
def role_row(role):     return role["name"]
def limit_row(entry):   return entry["group_type"]
def key_row(key):       return key["workspace_id"]
```

**All five lookups target fields that version `2026-10-21` removed.**

*`group_row`, `member_row`, `role_row`.* RBAC groups stopped returning `roles` and expose `role_ids`. Group members stopped returning `group_id` in favor of `rbac_group_id`; the response to removing a member changed the same way, so check any code that logs removals. RBAC roles replaced `name` with `display_name`.

*`limit_row`.* The value moved to `group.type`. This holds for organization rate-limit entries, workspace rate-limit entries, and the response returned after setting a workspace's rate limits.

*`key_row`.* A rename alone isn't enough. `scope.workspace_id` holds the ID of the key's workspace, and that includes the default workspace. An organization-scoped key has no `scope.workspace_id`, so the function needs a path for that case.

**Suggested revision:**

```python
def group_row(group):   return group["role_ids"]
def member_row(member): return member["rbac_group_id"]
def role_row(role):     return role["display_name"]
def limit_row(entry):   return entry["group"]["type"]

def key_row(key):
    workspace_id = key.get("scope", {}).get("workspace_id")
    return workspace_id or "(organization-scoped)"
```

Approval is pending a test for `key_row` with two inputs: a key in the default workspace, which should yield that workspace's ID, and a key scoped to the organization, which should yield the placeholder label.